A product that upgrades outdated dependencies in web projects charges customers a flat fee per job. After its developer swapped Claude Fable 5.1 for Claude Fable 5.2 and kept the highest thinking setting, session logs showed the agent launching helpers to double-check changes it had already made.

Those helpers are subagents, and Anthropic saw the same thing. In an agentic coding product at higher effort levels, such as `xhigh` and `max`, Anthropic observed Claude Fable 5.2 using subagents to review its own work. On the same tasks, Claude Fable 5.1 didn't do so. Effort is the parameter that controls how deeply the model thinks.

The flat fee is exposed, because subagents can account for a large part of what a session costs. The developer re-runs the effort comparison on the product's own evals and re-baselines cost and latency for Claude Fable 5.2.